**Bringing remote work back to the laptop**

During his commute, Oren started a refactoring job in the cloud. At his desk he wants to carry on in his own terminal. His first idea is to copy the conversation out of the browser and paste it into a new local chat.

Claude Code has a command for this. Teleport pulls a cloud Claude Code session, one that runs in a cloud sandbox, into your local terminal:

```text
/teleport
```

The opposite direction uses a flag instead. `--cloud` sends a local task to run in the cloud, which suits the moment when Oren is about to leave and wants the work to run somewhere other than his laptop.

Neither is Remote Control. That feature continues a local session from a phone or browser while code execution and files stay on the machine.